Monday's queue at a podcast-tools company holds two accounts. A radio network already has a user profile (Anthropic's per-customer record), and an indie developer buys API access from the company. Both are joining Enterprise Frontier Safeguards (EFS, in beta) on Claude Models on Google Cloud (Google managed), and neither takes the usual profile step.

The radio network gets no new profile; its existing one is marked as eligible. The developer's profile is created with `access_type` set to `passthrough`. In the Python SDK:

```python
import anthropic

client = anthropic.Anthropic()

profile = client.beta.user_profiles.create(
    name="Example Co",
    access_type="passthrough",
    policy_attestations={
        "efs_edc_20261119": {
            "type": "list",
            "eligibility_list_id": "elst_011CZkZEw1jJdr7oATSiWoB2",
        },
    },
    workspace_id="wrkspc_01JwQvzr7rXLA5AGx3HKfFUJ",
    betas=["platform-efs-attestation-2026-11-05"],
)
```

The field is spelled `accessType` in Java and PHP, and `AccessType` in C# and Go.